**I set up my connectors and skills on claude.ai on my laptop. Do I have to redo all of it on my phone and in Claude Code?**

You don't. Connectors, skills, and plugins that you add in claude.ai or the Claude desktop app are saved to your Claude account, so they are available in chat on the web, desktop, and mobile wherever you sign in. Claude Code picks them up too, provided you sign in there with the same account. The reverse direction has an exception for plugins: those you install from the Claude Code command line aren't added to your account.